Turn scoping is a beta option for mid-conversation system messages, the `role: "system"` entries placed inside `messages` in the Claude Messages API. It is switched on per message by setting `clear_at` to `"next_user_message"`. The model receives the text of that message for one turn. After that the message stays in the conversation history and costs no tokens. The request must carry the `mid-conversation-system-clear-at-2026-08-21` beta header.

```json
{
  "role": "system",
  "clear_at": "next_user_message",
  "content": "Format this answer as a numbered list."
}
```